# Reply to a colleague choosing between Amazon Bedrock and Microsoft Foundry

You asked what to enter on the vendor form for Claude Fable 5.2 and Claude Mythos 5.2. Here are the answers, field by field.

**Amazon Bedrock row.** Write `bedrock-runtime` as the endpoint, since it is the only one that serves these models. The model field takes an inference profile ID, for example `global.anthropic.claude-fable-5-2` or `global.anthropic.claude-mythos-5-2`.

**Foundry row.** Claude in Microsoft Foundry uses the plain IDs `claude-fable-5-2` and `claude-mythos-5-2`. Under hosting, put Anthropic infrastructure for both models.

**Eligibility.** Neither cloud removes the condition on Claude Mythos 5.2: only organizations verified through one of Anthropic's verification programs can use it. The Cyber Verification Program is one example. We would either apply to the program that covers our use case or ask our account team.

**Data retention.** Enter 30 days, which both models require, and note that both are Covered Models. They are unavailable under legacy zero data retention (Legacy ZDR) without express authorization from Anthropic.

**Input price.** The two models share their published prices. A million input tokens costs $8 USD at the base rate, $4 through batch processing, and $16 in fast mode. Last quarter's form shows $10, which is the base input price of Claude Fable 5.1 and Claude Mythos 5.1. Confirm which platforms offer fast mode before counting on it. In Foundry, fast mode for Claude Fable 5.2 is available for deployments hosted on Anthropic, under a separate ID, `claude-fable-5-2-fast`.